"Confirm Event Subscription Setup" is step 4 of the webhooks runbook in the Zoom plugin, a partner-built Claude plugin kept in Anthropic's knowledge-work-plugins repository. The step has two checks in the Zoom app config. Feature/Event subscriptions must be enabled, and the required event types must be both selected and saved.